One added line is enough for a Python program to cache a Claude prompt through its last cacheable block, that block included. Once cached, the content is reused without further work whenever a later request begins with the same prefix. The final statement here outputs the usage object of the response.

```python
client = anthropic.Anthropic()

response = client.messages.create(
    model="claude-opus-5-6",
    max_tokens=1024,
    cache_control={"type": "ephemeral"},
    system="You are a history tutor who explains causes and consequences.",
    messages=[{"role": "user", "content": "Why did the printing press matter?"}],
)
print(response.usage.model_dump_json())
```

The added line, `cache_control={"type": "ephemeral"}` at the top level of the Messages API call, selects automatic caching.